The share of customers a business loses and the share of revenue it loses are often not the same number, so an analysis of a private equity target can measure each. The customer count version is logo churn and the revenue version is dollar churn. Growth from upsell and cross-sell is measured too, as a percentage of beginning annual recurring revenue (ARR), under the name expansion rate. Anthropic's `unit-economics` skill, in the private-equity plugin of anthropics/financial-services, sets out these three definitions.